Anthropic's "A guide to the anatomy of effective commerce agents" (September 2, 2026) says a team contributing a skill also contributes its eval cases, including negative cases and boundary cases against neighboring skills. Because the full suite is too slow and expensive for every pull request, CI runs a core set of the highest-traffic requests and every safety case, plus cases for what changed. A skill change runs its own cases and its neighbors' boundary cases, a tool change runs every case that calls it, and a shared prompt change runs the full suite.